**One missing detail, two different actions**

A product manager at an electronics retailer is reviewing a plan for an order-help texting bot. Her concern is that if the bot must take an action on every message, a customer who forgets to give an account name might trigger a lookup with nothing to look up.

The SMS chatbot in the Claude Cookbook notebook "Tool choice" (published May 15, 2024) shows both cases. It uses the Claude API setting `tool_choice={"type": "any"}`, which obliges Claude to call one of its tools, on `claude-haiku-5-5`, with a system prompt telling Claude to ask for an unknown username. Given "I need help looking up an order", Claude Haiku 5.5 called `send_text_to_user` and asked for the username. Given "I need help looking up an order. My username is jenny76", it called the lookup tool `get_customer_info`.

Forced `tool_choice` is rejected with a 400 by Claude Opus 5.5, Claude Sonnet 5.5, and Claude Fable 5.1.